**Q: One of our users wants Claude to attach a file to a Gmail message, and another wants it to save a file to Google Drive. Which Claude Desktop setting controls that?**

A single managed configuration key covers both requests: `mcpFileUploadsEnabled`. In Claude Desktop v20.10192.0 (2026-12-29), setting it to `true` began to also let Claude attach files to Gmail messages and save files to Google Drive.

The key already existed, and that release widened what `true` permits. If your organization set `mcpFileUploadsEnabled` to `true` earlier, the same value allows these Gmail and Google Drive actions once a device runs v20.10192.0.